A video of what was run and tested is how a long-running agent can show its work when it returns to the person who assigned it. Michael Truell described this to Anthropic and credited the computer use capabilities in new Claude model releases with enabling it. He was talking about the remote coding agents that his company, Cursor, had been doing product work on.